An office manager at a small architecture firm is asked by a staff member whether the team may add a tool that converts plain-text notes into Word files. Before she agrees, she wants two answers: who built it, and whether anyone has checked who that builder is.

The tool is Markdown to Word, a plugin in the Claude marketplace, and its listing answers both questions. The maker is Pagespool. The developer tier shown for the plugin is Verified. That label has a stated meaning: "Verified plugins come from developers whose identity Anthropic has verified." What Anthropic verified, by that wording, is the developer's identity. She can note Pagespool as the maker and Verified as the tier, and the listing offers a "Learn more" link beside the tier for further detail.